A university lab technician wants students' forgotten Claude Code work on the lab's Linux machine to stop after an hour with nobody connected. The students use SSH remote sessions in Claude Desktop, where the Claude Code engine runs on the host. He put `{"unattendedLimitMinutes": 60}` in `/etc/claude-desktop-ssh/settings.json` and now needs to know what success looks like.

After connecting once from Claude Desktop and waiting a minute, he checks the logs at `~/.claude/remote/run/*/remote-server.log` as the SSH user. The last line about the settings file should read like this:

```
sets an unattended limit of 60 minutes
```

That line means the time limit is in force for the device whose remote server wrote that log. It speaks for that device only, so he reads each device's log, and he disregards lines older than the file. Every connecting device needs Claude Desktop 6.6395.0 or later.